**Is there any way to look for a hotel without leaving Claude?**

Yes. The Booking.com plugin, listed in the Claude marketplace on claude.com, lets you search for accommodation, compare options and find a place to stay directly in Claude. It covers more than hotels: the listing's tagline is "Find hotels, homes and more." Two of the listing's own examples are a pet-friendly beach house in Miami and a 5-star hotel near the Eiffel Tower.

To set it up, open the Booking.com listing at claude.com/marketplace/plugins/booking and select the "Add to Claude" button, which opens in a new tab. The listing advises using plugins only from developers you trust.